**Four mistaken beliefs about streamed tool calls in the Anthropic Python SDK**

Each belief below comes up in manual Claude API loops that use `client.messages.stream(...)` with tools marked `"eager_input_streaming": True`, a setting under which the server leaves tool input unvalidated.

**"Only prose can be shown live."** Tool input can be shown too. While iterating `for event in stream`, print `event.text` on `"text"` events and `event.partial_json` on `"input_json"` events, passing `end="", flush=True`. Eager streaming delivers the JSON fragments right away.

**"Bad tool JSON always raises."** One of three failure modes raises: JSON the SDK cannot parse at all produces `ValueError` from the stream iterator. The other two are quiet. Input cut off by the token limit becomes a valid partial object, visible only through `stop_reason == "max_tokens"`. Malformed JSON can also parse into a truncated or mistyped object, and nothing short of validating `block.input` on the `tool_use` block exposes it.

**"`schema_enforcement_failed` is a warning."** This stop reason means the model's output never matched the schema. The loop should fail, for example with `raise RuntimeError("output never matched the schema")`, and leave all tools unexecuted.

**"Checking for `tool_use` blocks is enough."** A safe loop examines `response.stop_reason` on the final message in a fixed sequence before it executes anything:

1. On `pause_turn`, it appends the assistant turn and continues.
2. On `schema_enforcement_failed`, it raises.
3. On `end_turn`, on `refusal`, or when the response contains no `tool_use` blocks, it breaks.
4. On `max_tokens`, it raises.
5. On any other value that is not `tool_use`, it raises.

A response that survives all five steps has stopped for `tool_use`, and its inputs then move on to validation.